When a Claude Managed Agents dream (a research-preview memory curation job) is missing from the default list yet can still be fetched with its ID, while the memory store that it produced sits unchanged, the pattern matches an archived dream. That state is permanent because dreams have no unarchive. Removing or otherwise managing the output store is a separate action, done with the Memory Stores API, since archiving affects the dream alone.